A report pulled for yesterday can differ by a few percent from the same report pulled several days later, and a request for a day that is too recent fails with an error that states the newest day on offer. Both behaviors come from how project analytics are published: usually 1 day behind, with the exact lag depending on the query, and subject to later revision. They apply to the Claude API's beta Get Project Usage endpoint, `GET /v1/organizations/analytics/projects`, which Claude Enterprise organizations call with the `read:analytics` scope.